**Recommended ranges in the Zoom plugin's RTMS bot example**

The RTMS bot example in the Zoom plugin (a partner-built Claude plugin in anthropics/knowledge-work-plugins) recommends a range for five of its settings for a Real-Time Media Streams bot:

- Connection attempts: 3-10
- Connection retry delay: 2s-15s
- Reconnect attempts: 2-5
- Reconnect base delay: 1s-5s
- Keep-alive interval: 3s-30s

The keep-alive interval, `keepalive_interval_ms`, defaults to 5000 and sets how often the bot sends a ping. The example attributes its lower bound of 3s to Zoom's docs.